While reviewing a colleague's pull request, a team lead named Hana notices that a grouped request lists a read first, then an update, a creation and a removal. She wonders whether the server will work through them from top to bottom.

For a FHIR transaction Bundle, an all-or-nothing group of entries, it will not. According to the bundle reference in the `fhir-developer` skill of Anthropic's Claude for Healthcare plugin, transaction entries are processed in a fixed order regardless of their order in the bundle:

1. DELETE
2. POST
3. PUT/PATCH
4. GET

The reason given is that this ordering allows references to work correctly within a transaction. In Hana's case the removal runs first, then the creation, then the update, and the read runs last even though it is listed first.